**The Whimsical Plugin for Claude**

Among the plugins listed in the Claude marketplace on claude.com is one named Whimsical. Its one-line summary reads: "Create and edit flowcharts, mind maps, wireframes, and other diagrams and docs". The summary names two actions, creating and editing, so the plugin covers both new material and changes to material that already exists, all from within Claude.

The marketplace listing describes the work in terms of inputs and outputs. Three kinds of input are named: ideas, conversations and code. Three kinds of output are named as well: visual explanations, editable diagrams and shared documents. According to the listing, the plugin turns the first group into the second, and the results are in Whimsical.

Six kinds of visual work are listed as things that the plugin can create:

- flowcharts
- sequence diagrams
- architecture diagrams
- mind maps
- wireframes
- interactive UI designs

This list is longer than the summary line, which mentions only flowcharts, mind maps and wireframes by name. Sequence diagrams, architecture diagrams and interactive UI designs appear only in the fuller description.

The place where the output is stored explains the words "editable" and "shared". Everything that a user creates through the plugin is saved in that user's Whimsical workspace. A mind map made during a conversation with Claude, for example, can be found in the workspace afterward, and both the user and the user's team can continue editing it and collaborating on it there.